**Worked example: predicting the spans of a Claude tool loop**

A Python application on the Claude API uses the tool-runner helper of the `anthropic` package, which executes the application's tools. In one run the SDK sends a request, the helper executes one tool, and the SDK sends a second request. During the first request the API also runs the server-side `web_search` tool. Which OpenTelemetry spans result?

Recall the terms. A span is a single timed step with a name, a kind, a status and key-value attributes, and a trace is the tree formed by spans with the same trace ID. Claude's spans are in beta as of October 13, 2026.

**Inside the process.** The SDK emits one CLIENT span per request and one INTERNAL span per tool the helper executes. That gives two CLIENT spans and one INTERNAL span.

**Inside Anthropic.** The Claude API uses the SERVER kind for requests, which gives two SERVER spans. Steps within a request are INTERNAL: each model run has a span, `web_search` has one, and so would any context compaction. The `web_search` span belongs to the API's set because the API ran that tool.

**Variation with Managed Agents.** API spans also cover each Managed Agents turn. Tracing a session, as the Claude Cookbook notebook of October 13, 2026 does, needs Managed Agents beta access, and the calls use this beta header value:

```python
BETAS = ["managed-agents-2026-04-01"]
```

**Reading the result.** Every span above follows the OpenTelemetry GenAI semantic conventions. A backend that understands `gen_ai.*` attributes shows the models, token counts and messages without custom mapping. Rewriting the application with another official Claude SDK would keep the span names and attributes the same.